**Claude for Android: refunds on an active subscription**

Claude for Android subscriptions that are still active go through an eligibility check before any refund. The Claude Support team performs this check and needs to complete it before it can assist with refunding a subscription purchased in the Android app. When you contact the team, provide any relevant details upfront so that it can help with the request.